**Q: So a reviewer just left comments on a pull request that Claude Code opened for me last week, and I have dozens of old sessions. I can't remember which conversation made it. Any quick way to find it?**

Use the pull request's URL as your search term. Run `/resume` in Claude Code and paste the URL into its search box, and the search finds the session that created that PR.

Claude Code 2.1.122 (April 28, 2026) introduced this lookup for four hosts: GitHub, GitHub Enterprise, GitLab and Bitbucket. It matches the session that created the pull request, which is the conversation you're after. If your installation might be older, `claude --version` shows the version.